**Q: I'd love to kick off a long job near the end of the day and just quit the Claude desktop app. Is there a way to do that without killing the Claude Code session?**

Choose the **Cloud** environment when you set up the session. In the desktop app's **Code** tab, click the environment selector, the first control in the row under the prompt box, and select **Cloud**. The Claude Code session then runs in the cloud and continues even if you close the app.

The **SSH** environment offers something similar with a caveat: a running task on your remote machine can keep going while the desktop app is disconnected, but with a Claude account it can stop when its sign-in expires.